**How wide is third-party coverage for self-hosting Claude Managed Agents sandboxes? A count and names would help.**

Eleven providers publish guides for their own platforms: AWS Lambda MicroVMs, Blaxel, Cloudflare, Daytona, E2B, Fly.io, GKE Agent Sandbox, Modal, Namespace, Superserve and Vercel.

Read that as a list of who has written a guide, not as a limit on where you can run. Anthropic's documentation for self-hosted sandboxes (a beta feature of Claude Managed Agents) describes how to build a worker on any sandboxing platform. The worker is the process on your infrastructure that claims sessions from the environment's queue and runs their tool calls. If you use Blaxel or Superserve, for instance, you can follow that provider's guide. On an unlisted platform, follow Anthropic's general instructions.